**Error codes of Archive Environment (Claude API, beta)**

Archive Environment, the beta Claude API endpoint `POST /v1/environments/{environment_id}/archive`, lists two specific error codes:

- `claude_code_key_creator_not_member`, with HTTP status 400
- `organization_on_hold`, with HTTP status 400

Each code is the value of `error.details.error_code` in the response body. These two are not the only possible failures, because any method of the Claude API can also return the general HTTP errors.